Nadia leads a two-person team with two jobs to automate. The first takes a pasted paragraph and returns typed fields in one request. The second must search a codebase, run commands, call an internal lookup function, and only then report in a fixed shape. She isn't sure one product suits both.

For the first job, API Structured Outputs fits: it is structured outputs used directly with the Claude API, meant for single-turn requests without tool use. For the second, structured outputs in the Claude Agent SDK fit, because they return JSON validated against a schema after multi-turn tool use. Nadia passes the schema to `query()` through `outputFormat` in TypeScript or `output_format` in Python and reads `structured_output` on the result message. Her lookup function can be provided as a custom tool, which the agent calls during execution before it returns the structured output.